If one customer of your Claude-based product misbehaves, must everyone else lose access too? Not necessarily. Anthropic can direct a safety enforcement action, for example a ban or a restriction, at that customer alone rather than at the whole organization, and when the action is scoped that way it leaves other customers' requests untouched. What makes this scoping possible is a Claude Platform user profile created for each person or company that you serve.